**Structured outputs in the Claude Agent SDK**

Structured outputs are a Claude Agent SDK feature that changes what an agent returns. In place of free text, the model produces JSON, and that JSON is validated against a schema. The schema is the developer's own description of the result's shape: which fields it has and what type each one holds. An agent that would otherwise write a prose account briefing can, with structured outputs, return an object with named fields such as `account_id` and `health`.